A typo in Hana's automation sent `/secruity-check` instead of `/security-check`. The run didn't fail; she got a conversational answer back, and her old check for an "unknown" result never fired.

This is how the Claude Agent SDK treats a `/<name>` that matches neither a command in the session nor a built-in Claude Code command. The query doesn't fail. Claude Code forwards the prompt to Claude as an ordinary message, with a note that the command didn't run, so a model turn is spent and Claude's reply comes back. Before Claude Code v2.1.274, an unmatched name returned `Unknown command: /<name>` as the result, with no model turn. Hana's check relied on that older text. The `slash_commands` field of the `system/init` message lists the commands her session offers.